**The check on one of our automatic controls in claude.ai Security posture is failing, and we've decided to live with it. Can we record that decision, or does the check have to pass first?**

You can record it now, provided the control is one that takes attestations. Most Security posture controls do, automatic ones included, and the outcome of the check doesn't matter: passing or failing, the control can still carry one.

An attestation is a person's recorded statement of where the organization stands on a control. It comes from a human and is separate from what any check found. For your case the fitting value is Accepted risk (`accepted_risk`), meaning that the control isn't in place and the organization accepts the risk. Someone who can attest enters it on the Security posture page.